**Q: Someone told me Vibecode uses Claude Managed Agents as its default integration, not some optional add-on. Is that accurate?**

That matches Anthropic's account. According to Anthropic's April 8, 2026 announcement, Vibecode helps its customers go from a prompt to a deployed app using Claude Managed Agents as the default integration, which Anthropic describes as powering a new generation of AI-native apps. Anthropic also gives a speed figure for this customer: Vibecode's users can spin up that same infrastructure at least 10x quicker than before. Managed Agents is Anthropic's suite of composable APIs for building and deploying cloud-hosted agents.